**I've practiced for twenty years. Why does /chronology force a privilege choice on me instead of showing a warning and moving on?**

The claude-for-legal `/chronology` skill gives its reasoning directly: "a warning gets read once and forgotten." A gate works differently, the skill argues, because Claude will not extract until you select a privilege posture (cleared, mixed, or abort), and that forces the decision into the record. As a result, every chronology file carries its own provenance. Someone who opens the file later can tell whether its entries were derived from privilege-screened material.